Guests at a ski resort text a concierge agent that can check lift status and book lessons. Its Python loop makes one Claude API call and treats whatever comes back as final, so some guests receive half a task.

Two `stop_reason` values mean the work isn't over. With `tool_use`, Claude wants to call a tool, so the application executes it (the lift-status lookup, say) and continues the conversation. With `pause_turn`, which occurs in agentic flows, the model has paused and can be resumed. A natural finish is reported as `end_turn`.

```python
if response.stop_reason == "tool_use":
    ...  # execute the tool, then continue
elif response.stop_reason == "pause_turn":
    ...  # resume the paused turn
elif response.stop_reason == "end_turn":
    ...  # send the reply to the guest
```

The remaining values, such as `max_tokens` and `refusal`, need branches of their own.